**Speed-to-lead stops on volume anomalies**

Speed-to-lead, a skill in Anthropic's Small Business plugin, sets the rule that "Volume anomalies always stop and ask, in every mode." A volume anomaly here means an unusual flood of inquiries, since a broken web form or a bot can produce dozens of submissions. Claude is told to hold off and ask the owner. The skill's gotchas file warns that a burst of replies from the owner's domain, 32 in one hour in its example, destroys their sending reputation and hits their real customer mail for months afterward.